# Self-check: three Claude Code distinctions people get wrong

Decide whether each statement is true, then read the answer.

**Statement 1: "Slack is one of the Claude Code surfaces, and each surface runs a different engine."**

False on both counts. A surface is any place where you access Claude Code, and the surfaces are the CLI, VS Code, JetBrains, Desktop and claude.ai. They all share the same engine. Slack is an integration, as is the Chrome extension. An integration connects to a surface without being one.

**Statement 2: "To get a cloud session into my terminal, I use `--cloud`."**

False. That flag works in the other direction and sends a local task off to run in the cloud. The command that pulls a cloud Claude Code session into a local terminal is `/teleport`.

| Direction | Use |
| - | - |
| Cloud session to local terminal | `/teleport` |
| Local task to cloud | `--cloud` |

**Statement 3: "An unattended run is fine without tests, because Claude will report when it's done."**

False. Unattended runs depend on a verification loop, and so do `/goal` and dynamic workflows. A verification loop means Claude has a check it can run, such as a build or a test suite, and repeats its work until that check passes. Remove the check and nothing but the agent's own judgment marks the work as finished. Before starting an unattended run, name the check in your request, for example "keep going until the build succeeds."